The Configuration Interaction Audit, stage 3 of the attack-surface-analysis skill in the Claude Security plugin for Claude Code, supplies a list of eight interaction patterns to check among runtime options. They are fallback downgrade, master-switch shadowing, normalization override, precedence override, mode crossover, split enforcement, limit bypass and feature collision. Each names a way that configuration options or their sources can interact dangerously.